The limit on conference sponsorships isn't written in any document; it lives in the head of Bashir, the events lead. Each time a salesperson asks in Slack, the thread waits until he is out of meetings to type the same two sentences.

Claude Tag can keep an answer like that in channel memory, the saved entries that apply to everyone's threads in a channel. When a question has no doc to cite and a person on the team answers it in the thread, someone tells Claude to save it:

```text
@Claude remember for this channel: conference sponsorships are capped at $5,000, and the events lead approves each one.
```

The next person who asks gets the answer from channel memory instead of waiting for Bashir. This suits answers that will come up again. When the policy changes, ask `@Claude what do you remember about this channel?` and tell Claude to update the entry.